A contractor tries to download New York's Medicaid guidance with a command-line script, and the requests come back refused. She wonders whether the problem is known and how much material she is facing. The state Medicaid policy checklist in the fraud-detection skill of Anthropic's anthropics/healthcare repository records the same behavior: its note for New York reads "curl 403s; ~2,500 pp". Requests made with curl, the command-line download tool, return 403 errors, meaning the server refuses them.

The row lists the discovered index at https://www.health.ny.gov/guidance/ohip/medicaid/index.htm, with about 60 PDFs totaling roughly 2,500 pages. New York is marked `[x]`, complete, in a checklist whose loop scrapes policy-PDF links in Chrome.